**The conversation is still resent, so where do the savings come from?**

Each turn of a Claude agent loop has old content and new content. The old part can be billed at no more than a tenth of the input price, with the exact figure varying by model, and handled faster. The new part is written at 1.25x the input price. Prompt caching produces this split without ending the resending. Because agent turns typically follow within seconds and the default lifetime is 5 minutes, most tokens on every turn get the discount.